Claude in Chrome is a Chrome extension that brings Claude into a person's web workflow. It is available to paid plan users on the Chrome web browser. Inside the browser, Claude operates with the user's own permissions, logins and context, and it uses them to take action on the sites the user visits every day. It can see what the user sees and click what needs clicking.